While adding Claude to a logistics route-planning service, a C# developer decides to let the request use Claude Platform's advisor tool. He has `using Anthropic.Models.Messages;` at the top of the file and cannot find a matching class among those types.

He is looking in the wrong namespace. In the Anthropic C# SDK the advisor tool is a beta feature, and its type is `BetaAdvisorTool20260301`. Beta tool types, named `BetaTool*` or otherwise prefixed with `Beta`, belong with the beta request types in `Anthropic.Models.Beta.Messages`, and the request is sent through `client.Beta.Messages.*`.

The switch affects the request object too. Both namespaces define a class called `MessageCreateParams`, so the route planner must use the beta one when it calls `client.Beta.Messages.Create`. Its user turns become `BetaUserMessageParam`, and its tools go in an array of `BetaToolUnion`.